**Q: I figured I'd be extra safe and use both the `fallbacks` parameter and the fallback middleware in the Claude SDK. Now the SDK says `fallbacks` isn't supported with the middleware. Why can't I stack them?**

They do the same job, so the SDK doesn't allow them together. The middleware is client-side fallback, the beta Claude Platform feature that retries a refused request on models you list. When a request containing `fallbacks` goes through a client that has this middleware, the SDK raises an error locally, before the request is sent.

Pick one mechanism for that request. Either delete `fallbacks` from it and let the middleware handle refusals, or keep `fallbacks` and send the request from a client with no middleware.